**How to give a Claude Tag Bundle access to repositories on a GitHub Enterprise host**

Suppose your code is on a GitHub Enterprise host named `ghe.example.com`, in the GitHub organization `platform`. These steps use the Claude Tag API, which is in beta (`experimental-claude-tag-2026-10-21`) and available to Claude Enterprise organizations only.

**1. Confirm that the organization counts as connected.** The host must be set up in claude.ai, and the GitHub organization must have that host's GitHub App installed. The test on github.com is different: there the organization needs Claude's GitHub App installed and a connection in claude.ai. Personal accounts and suspended installations don't qualify. On either host, the App reaches only the repositories that its installation covers.

**2. Write entries that begin with the host.** `host/owner/repo` names one repository, and `host/owner/*` names every repository that the App reaches in the organization. They mirror `owner/repo` and `owner/*` on github.com. The `host` part is never `github.com`.

**3. Put them in the write access list.** A Bundle has two lists. Write access goes in `repositories` (`Repositories` in C# and Go). Read-only access goes in `read_only_repositories` (`readOnlyRepositories` in Java and PHP, `ReadOnlyRepositories` in C# and Go). Host-prefixed forms are accepted only in the first, so the read-only list has no form for a GitHub Enterprise repository.

A JSON body for Update Bundle Repositories:

```json
{"repositories": ["ghe.example.com/platform/deploy-tools"]}
```

A list that you send replaces the stored one. Read the current list first, and include the entries that you want to keep.